**Spend-limit message history on the Claude apps gateway server**

The Claude apps gateway's spend-limit message, returned with a `429` when a developer is over a cap, changed with the gateway server version. Before v2.1.319, it named the period and the reset time:

```text
spend limit reached (daily; resets 2026-08-08 00:00 UTC)
```

Before v2.1.225, it was only `spend limit reached`, with no period and no reset time, and the response had no `retry-after` header. From v2.1.319, the message gives the UTC reset date for a cap above `"0"`.